While reorganizing a large repository, a build engineer named Kwame has Claude Code running commands in several folders. One command fails with `Could not confirm that working directory "<cwd>" is the directory that this command was permission-checked in`, where `<cwd>` is the folder's path. Later he meets another error containing `no longer leads where it did`. He begins to suspect that his configuration is broken and considers resetting it.

Neither message calls for that. The first says Claude Code could not verify that the command's working directory, the folder it runs in, matches the one its permission check covered. Both messages share one remedy: ask Claude to try again.

Kwame simply types, "Try that again." The fix is the same across the Claude Code CLI, the Desktop app and cloud sessions.